**Upgrading offers no fresh start for edited history**

One might hope that sending a modified conversation to a model higher up would wipe the slate, since that model did not write the earlier reasoning. On the Claude API it does not. When Claude Opus 5.5 reads a Claude Haiku 5.5 thinking block, it verifies the content preceding that block as well, and an edit from before the upgrade is caught. The test responsible is the preserved-thinking prefix check, which covers blocks inherited from other models.